To refresh its forecasts, a surf-report agent on Claude Managed Agents runs a weather vendor's SDK inside its sandbox. The SDK reads its key from an environment variable, and the developer's stopgap has been to write the key into the system prompt and ask the agent to export it.

Vaults offer a proper route. On June 9, 2026, Claude Managed Agents vaults gained environment variable credentials, which securely inject secrets into the agent's sandbox for CLIs, SDKs, and other services that authenticate through environment variables. The developer stores the vendor key in a vault as an environment variable credential and deletes it from the prompt.

A related control followed on June 30, 2026: the `injection_location` setting on these credentials decides whether the value is substituted, at egress, into the agent's outbound request headers, the request body, or both.